**Q: Is there a short checklist for handling Zoom OAuth tokens properly?**

The OAuth token lifecycle guide in the partner-built Zoom plugin, part of Anthropic's knowledge-work-plugins GitHub repository, gives five best practices:

1. Cache S2S tokens, so the app doesn't request a new one on every API call.
2. Refresh before expiration, with a 5-minute buffer.
3. Always save the new refresh token, because Zoom issues a new one on each refresh and the old one becomes invalid.
4. Encrypt tokens at rest, meaning before they are stored in the database.
5. Handle revocation gracefully by detecting a revoked token and prompting the user to re-authorize.

S2S refers to Zoom's S2S OAuth flow, which has no refresh token and requests a new access token before the current one expires.